**Filling in a budget spreadsheet for a subtitle tool**

A video-course platform plans to polish subtitles with Claude Sonnet 5, and the developer's spreadsheet has only one "cost per token" cell. Finance asks for something more accurate.

Claude Sonnet 5 has several rates, each per million tokens (MTok):

| Item | Price |
| :--- | :--- |
| Input | $2 |
| Output | $10 |
| 5-minute cache write | $2.50 |
| 1-hour cache write | $4 |
| Cache read | $0.20 |

The three cache rows belong to prompt caching: writes cost more than plain input, and reads cost a tenth of it on this model. The Batch API takes 50% off input and output.

For a month with 30 MTok of input and 10 MTok of output, the base cost is $60 plus $100, or $160. The same volume sent through the Batch API costs $80.